Mei builds Mac automation tools with Claude Code's Bash sandbox on. Her scripts need to send Apple Events, and she wants Claude to clone a helper repository into her working folder. She planned to commit the exceptions to the project's `.claude/settings.json`.

That file is the wrong place. Three Claude Code keys that loosen the sandbox can be set only in user settings (`~/.claude/settings.json`) or managed settings (what an organization deploys), not in project or local files:

- `sandbox.allowAppleEvents` lets sandboxed commands send Apple Events on macOS.
- `sandbox.allowNestedUserNamespaces` lets sandboxed commands create user namespaces on Linux and WSL2.
- `sandbox.allowNewRepositories` lets sandboxed commands clone or create Git repositories in the working directory on macOS.

Mei needs the first and third, and she adds them to her user file.